**Isn't restricting worker tools just tidiness?**

*I assumed that limiting my research workers in Claude Managed Agents (beta) to web tools was only about keeping them on task. Wouldn't leaving bash on be harmless?*

Keeping them on task is one reason: scoping a worker to `web_search` and `web_fetch` stops the cheap model from wandering into bash or the filesystem. The scoping is also the team's security boundary. Workers read arbitrary web pages, which are untrusted input, so you want the blast radius of that input limited to searching, fetching and reporting back. The orchestrator, the frontier agent that plans the work and reads the workers' reports, is given no tools of its own. This Python value for the worker's `tools` argument sets the scope:

```python
tools = [
    {
        "type": "agent_toolset_20260401",
        "default_config": {"enabled": False},
        "configs": [
            {"name": "web_search", "enabled": True},
            {"name": "web_fetch", "enabled": True},
        ],
    }
]
```